**Decision guide: is deal-screening the right skill for this request?**

The `deal-screening` skill ships in the private-equity vertical plugin of Anthropic's anthropics/financial-services repository. The questions below help decide whether it fits.

*What has arrived?* The skill is built for inbound deal flow: a CIM (confidential information memorandum), a teaser or broker materials. It extracts the main metrics from them, checks them on a pass/fail basis against the fund's investment criteria and writes a one-page memo.

*What decision is pending?* Three situations are named as the intended uses. One is reviewing new deal flow, another is triaging inbound materials, and the third is deciding whether to take a first call.

*How is it invoked?* The skill's description lists these trigger phrases:

- "screen this deal"
- "review this CIM"
- "should we look at this"
- "triage this teaser"
- "deal screening"

*Are the fund's criteria on hand?* On a first screening, the skill tells Claude to ask for them upfront. Once the user confirms them, Claude is to save them in memory for future deals.

*What kind of answer comes back?* Expect one of three verdicts: Pass, Further Diligence or Hard Pass. Alongside the verdict come a bull case of 2-3 bullets on why this could be a good deal, a bear case of 2-3 bullets on key risks and concerns, and the key questions that would need answering on a first call.